A finance administrator at a company with a negotiated discount notices that an agent session stopped at its spending limit, although the actual charge seems lower than that limit. The session also used subagents, and she wonders whether their work was counted.

Both observations match how a Claude Managed Agents session budget works (beta header `managed-agents-2026-04-01`). The budget is an enforced spend cap that counts model token cost at public list price, summed across every thread in the session, including subagent threads. List price applies regardless of any negotiated discount, so the cap fires at or before the actual charge.

She can check the figure herself, because the number can be reproduced from `session.usage`, which holds the cumulative token counts, plus the public rate card. When she picks a value for `max_list_cost`, she should calculate in list prices and include the subagents' tokens.